**Building an auto-remediation bot that acts on error hints. Any to exclude?** It parses Claude API errors from our Claude Managed Agents (beta) runs and applies whatever fix the text proposes. Our cloud sandboxes use `limited` networking.

**Answer:** Exclude the network-access hint. A sandbox-restriction error, returned when code in a `limited` cloud sandbox makes a Claude API call that is restricted there, may end by suggesting a sandbox with full or unrestricted network access. A bot that acted on it would enable `unrestricted` networking, and with that setting anything in the sandbox can leave it. The right response is to move the failing calls out of the sandbox, so have the bot flag them for that change. It shouldn't add hostnames to `allowed_hosts` for these errors either, since that doesn't fix them.